An IT administrator at a research institute keeps an inventory of installed software and records the terms for each item. A lab has asked to use the nextflow-development skill, part of Anthropic's bio-research plugin, and she needs the terms for the outside tools involved. The skill lists three licenses, each with a link.

The nf-core pipelines are under the MIT License, documented at https://nf-co.re/about. Nextflow, which runs those pipelines, is under the Apache License, Version 2.0, documented at https://www.nextflow.io/about-us.html. The NCBI SRA Toolkit is in the public domain, with its license file at https://github.com/ncbi/sra-tools/blob/master/LICENSE. Her inventory therefore gets three entries with three different sets of terms: MIT for the pipelines, Apache 2.0 for Nextflow, and public domain for the NCBI SRA Toolkit.